The `error` event on a stream is one form a structured-output schema failure takes on Claude Opus 5.6 and Claude Sonnet 5.6. Amazon Bedrock sends it on streams and returns a 400 otherwise. On a message thread, a stream that has already delivered part of the tool call ends with the same event. The request itself is valid in each of these cases. Discard the output and handle the failure like `stop_reason: "schema_enforcement_failed"`, the 200 form that means output never matched its JSON schema.